**plan-payroll: anomaly review and projected cash**

The plan-payroll skill in Anthropic's Small Business plugin instructs Claude not to batch the review of payroll anomalies, the flagged problems such as a missing punch on a timesheet. The standard is "One decision per person per issue." The skill also forbids describing money expected from invoice reminders as though it had already arrived. Any cash that is projected has to carry a label saying it is projected.